**I'm an Admin in the Claude Console, so I can finish linking our cloud account to Anthropic on my own, right?**

Only if you are also an admin of the cloud account. Your Claude Console role covers the work in Anthropic's Verification Portal, but part of the process is a short setup that runs inside the cloud. Who counts as an admin differs by provider:

- **AWS:** an account admin
- **Google Cloud:** a project owner
- **Microsoft Azure:** a directory admin and subscription owner

If that person is someone else, you can send them the setup commands that the portal shows for the account you entered.